Answering a clinical registry question can mean interpreting a record, reconciling notes that conflict and grasping what the clinician intended, even when all the documents come from the same hospital. The records themselves are inconsistent, messy and frequently spread over several systems and formats. That complexity is the reason traditional automation of clinical data abstraction often disappoints, and the reason purely manual workflows stay expensive and hard to sustain, according to Anthropic's case study on Carta Healthcare.